**Q: How does a model like Claude decide what comes next as it writes code?**

It computes a probability for every token (a piece of text from its fixed vocabulary) and picks from the top. Lydia Hallie's July 7, 2026 article on Claude Code uses this fragment as an example:

```
const x = await
```

After it, a well-trained model puts high probability on `fetch` and near-zero on `banana`. Those probabilities come from the weights, also called parameters, which are billions of numbers organized into large matrices. To predict one token, the model runs the input through those matrices in a long chain of matrix multiplications and reads the probabilities at the end.